**I've checked everything: our Claude apps gateway policy has a `desktop` key, Claude Desktop is 2.9939.2 or later, the machine's managed settings name the gateway, and it connects over HTTPS on our private network. The Code tab still comes up without our `code` settings. What am I missing?**

Look at whatever proxy sits in front of the gateway. Those four conditions are the ones required for a policy's `code` block (its Claude Code settings) to apply in Claude Desktop's Code tab, but a proxy can defeat them. When the proxy answers `/managed/settings` with its own 404, the Code tab starts without your `code` settings, even on a machine that satisfies all four. Check whether the proxy is responding to that path itself, and if so, change it so the request reaches the gateway.